Each delivery that Anthropic makes to an Inference hooks endpoint has its own unique identifier, and the identifier shows up twice. A Claude Enterprise organization's AI security server, which receives these signed `POST` requests and returns verdicts, might log headers in one component and parse bodies in another. Both components see the same value. In the body it is the `request_id` field, and among the headers it is `webhook-id`.